Adding a scope to a Zoom User OAuth app may not be enough for people who installed or authorized the app earlier: they may need to authorize again before the new scopes are granted. The fix therefore has two parts in sequence, first adding the missing scopes and then reauthorizing users. This re-consent warning appears in the Token and Scope Troubleshooting guide, which belongs to the partner-built Zoom plugin for Claude in Anthropic's knowledge-work-plugins repository.